**Limits of Run directly on this PC**

**Run directly on this PC**, which runs Claude Science code on Windows outside the virtual machine, doesn't support everything. Conda packages and Claude Science's built-in R don't work yet. To use either, switch the setting off, or connect another machine if your PC can't run the virtual machine. Several other things may not work: Git, Node.js scripts, programs that need a license server, and programs installed in your user folder.